Marcus, a delivery driver, has had a Claude account for a while. One morning he opens the Claude mobile app, tries to sign in, and gets a message about age instead of his conversations. He assumed that age checks only mattered for people signing up for the first time.

What Marcus has met is the minimum age requirement access restriction, which enforces Anthropic's rule that Claude users be at least 18 years old. In the Claude mobile app it can block two things: creating a new Claude account and signing in to an existing one. Having an account already does not keep the message from appearing. The message means that the app store on his device has identified him as under 18 based on his account information, so his Google account or Apple Account is the place to look.